"Everyone ships" is the first of five principles in "The Claude Code guide for startups" (August 20, 2026). It holds that agentic coding lowers the barrier to entry, so the person who understands a problem can ship the first version of the fix. In support, the guide says Claude Code lets people create functional features without being fluent in a coding language or knowing how to use an IDE (integrated development environment).